An IT architect at a university is comparing tools that let staff ask Claude about internal work. He has two questions for each candidate: are the answers tied to real company material, and do they take account of who is allowed to see what?

For Zoom Agentic Search for Claude, the Claude Marketplace listing addresses both points in one sentence. It says the product gives "grounded, permission-aware responses using Zoom's unified context layer." Grounded refers to answers built from the user's meeting summaries, work conversations, documents and connected data sources. Permission-aware means retrieval follows the permissions the user already has. The unified context layer is Zoom's name for what supplies that context. The architect records these in his comparison as the listing's claims about the product.